An attacker able to slip code in somewhere between a commit and a deployment can skip the work of finding a vulnerability. That is Anthropic's argument for securing the build pipeline, made in "Preparing your security program for AI-accelerated offense." Defenses can be adopted in stages, starting with establishing which commit produced each artifact and moving up to a build that is itself verifiable. Those stages correspond to the lower and higher levels of the SLSA security framework, the graded path that Anthropic cites.